**Ten minutes before the bookmark**

Ten minutes is how far back from a saved bookmark each read is told to begin, the bookmark being the point where a given source was last read. A failed read does not move that point, and the failure has to be made visible by naming the unreadable source in the brief. Both rules come from `agent.md`, the run instructions of the Daily brief quickstart, Anthropic's weekday Slack and GitHub briefing agent on Claude Managed Agents.